An online tutoring product has students halfway through long physics sessions that began on Claude Opus 4.8 with thinking turned on. The developer wants to switch models this week and has drafted a workaround: finish every open session on the old model, out of worry that the new one would lose the reasoning built up so far.

Preserving that reasoning doesn't require the workaround. Claude Fable 5.2 reads the thinking blocks from earlier Claude Opus 4.8 turns. These are the content blocks of type `thinking` in earlier Messages API responses. A conversation that starts on `claude-opus-4-8` and moves onto `claude-fable-5-2` keeps that reasoning.

The developer can point an open session's next request at `claude-fable-5-2`, with the earlier `thinking` blocks left unchanged in the `messages` history. The request itself still needs the other migration changes that Claude Fable 5.2 requires.